A law student who expects to be questioned on a case in class, and wants to know which parts of the reading need another pass first, can turn to a skill built for that. It forecasts what the professor will probably ask, runs a Socratic question-and-answer drill on those questions, and marks the weak spots. The skill is called cold-call-prep. It ships in the Law Student plugin of Anthropic's anthropics/claude-for-legal repository on GitHub and is invoked as `/law-student:cold-call-prep`.